# Troubleshooting gift planning with Claude

**The suggestions feel generic.**
The likely cause is a prompt that gives categories instead of details. Replace a broad label with what the person actually does or complains about. "Really into skincare lately" gives Claude something to work with, but "Just started using retinol and complains about dry winter skin" produces more targeted ideas.

**You have no details to give because you barely know the person.**
Reverse the roles and let Claude ask the questions:

> I'm completely stuck on my brother-in-law. I don't know him that well and I never know what to get him. Can you interview me about him? Ask me questions that might help surface a good gift idea.

Answering Claude's questions prompts you to think about the recipient differently, and that shift can bring out the right gift.

**The list has general ideas but no prices or availability.**
An entry such as "loose leaf tea sampler" is an idea rather than something you can buy. Ask Claude to search the web for specific products and state your criteria: a price ceiling such as under $25, good reviews, and a preference for pickup at nearby stores this week, with online options included in case you need to order.

**You cannot find the web search toggle.**
The new Claude experience does not have one. Nothing needs to be switched on there, because Claude searches the web by itself when a search would help.